With one afternoon left before a demo, a solo developer notices that his board-game rules explainer pays full input price for the same rulebook on every turn. He assumes fixing this means restructuring his Claude API code.

Prompt caching needs little setup, and there are two quick routes. Automatic caching places the breakpoints, the markers for what gets cached, on his behalf. Alternatively, the Claude API skill that ships with Claude Code can add caching to the existing integration from one prompt:

```text
/claude-api add prompt caching to this integration
```

On the code behind Anthropic's cost measurements, the skill set three breakpoints: one on the system block and one on each of the two most recent user turns. That placement is what it chose for that code, so he should review what it picks for his own. Per-request text such as a timestamp must stay after the last breakpoint.